**Q: I wanted to chart usage per connector tool from Claude for M365 spans, but they all say `mcp_tool`. Did I misconfigure my OpenTelemetry collector?**

Your collector is fine, because the add-in normalizes names on spans. On `agent.tool_execution`, the span for a tool call, `tool_name` identifies the add-in's own tools, for example `get_cell_ranges` or `execute_office_js`. MCP connector tools are recorded as the literal `mcp_tool`, and any other name that is not one of the add-in's own tools becomes `unknown_tool`.

Three other attributes describe the call. `tool.id` is the unique invocation ID. `tool.caller` is `direct` when the add-in runs the tool and `server_tool` when the model provider runs it. `tool.owner` is `first_party` for built-in tools and `third_party` for MCP connector tools.